**Planning memo: an overnight refactoring agent on Claude Fable 5.2**

The agent refactors a codebase overnight at `high` effort and leaves a handoff for the morning engineer. This memo lists the prompt changes to trial in new conversations.

**Delegation.** A skill and an agent file both tell the model to pass work to subagents. Lines like these can also sit in the system prompt, so all three places get read before migration. If Claude Fable 5.2 delegates too much in trial runs, the unneeded lines are removed.

**Visible budget.** The harness shows the model a large token budget and what remains of it. Claude Fable 5.2's spending shifts with the size of such a budget. In Anthropic's coding tests at `high` and `xhigh` effort, taking a large one away reduced cost while performance stayed equivalent. We will trial runs without it. That finding says nothing about the API's beta task budgets feature, which wasn't tested.

**The handoff.** Early testers judged Claude Fable 5.2's writing better than Claude Fable 5.1's and about as clear as Claude Opus 5.5's. The morning engineer still hasn't seen the night's tool calls or files, so the handoff must stand alone. We will adapt Anthropic's suggested "Communicating clearly" system prompt section. It asks for self-contained messages for an intelligent but low-context reader, key points first, no undefined references or invented terms, mostly ASD-STE100 Simplified Technical English, prose for connected ideas, bullets for separate items, and brevity that keeps key context.

**Expected effect.** Anthropic's agentic tests showed less dense Claude Fable 5.2 reports with fewer semicolons, plus shorter sentences on workflow automation tasks. Length and specific details depend on the use case, so we will add a request to list the changed files.